An application's user interface needs to stay in step with a session as that session passes through its lifecycle. The partner-built Zoom plugin for Claude, which helps with planning, building and debugging Zoom integrations, recommends SDK session events for this: the developer follows lifecycle transitions through those events and changes the UI accordingly. This guidance appears in the plugin's cobrowse-sdk skill, in the GitHub repository anthropics/knowledge-work-plugins, on the example page titled Session Events.